# How classification shapes an Enterprise Frontier Safeguards offering

A company that builds on Claude can offer Enterprise Frontier Safeguards (EFS) to its own customers, who are called end customers. Each offering the company provides is classified as either promptable or non-promptable, and most EFS requirements follow from that label. Specifically, the classification answers two questions: which end customers the offering may serve with EFS, and how many user profiles the company must create. A user profile is what requests are attributed to, by sending the profile's ID on each request.

The first question has a stricter answer for promptable offerings. A promptable offering can extend EFS to eligible end customers and to no one else. Timing matters as well, because each of those customers has to be eligible at the point when the company first serves them.

Non-promptable offerings have more room. On Claude Platform, such an offering can serve its entire base of end customers with EFS. Eligibility is demanded only of end customers who store their own safety data and review their own Safety Cases.

An end customer who falls outside the eligible group for a promptable offering is not necessarily turned away. The company may continue serving that customer, just without EFS, under standard data retention and human review.

Consider a company with one offering of each kind on Claude Platform and an end customer that is not eligible. Through the non-promptable offering, that customer can receive EFS, provided it is not one that stores its own safety data and reviews its own Safety Cases. Through the promptable offering, the same customer gets standard data retention and human review.